Benedikt, a support engineer, started Claude Code with a link to his team's plugin build. The session opened normally, but none of the plugin's skills are available.

```bash
claude --plugin-url https://example.com/support-kit.zip
```

The `--plugin-url` flag downloads a plugin's `.zip` archive at startup and loads it for one session. If Claude Code can't fetch the archive, or the archive is invalid, it starts without the plugin and records a plugin load error. A session that opens is therefore no proof that the plugin loaded. To review the error, Benedikt opens the plugin manager inside the session and goes to its **Errors** tab:

```text
/plugin
```

Since either a failed fetch or an invalid archive produces this outcome, the address and the `.zip` itself are what he examines. Any URL he passes should be an archive he controls or trusts.